**Q: I'm new to purchasing. I'm asking for prices at 1,000 and 5,000 pieces, and my guess is that I should insist on a separate price for each instead of accepting one number. Is that right?**

A: Yes, that matches the guidance in the Claude for Manufacturing plugin. The bid-comparability reference of its supplier-quote-request skill says a quote request should require the unit price at each stated quantity, separately. Each quantity you ask about is a quantity break, and the bid should carry one line per break. With breaks at 1,000 and 5,000, you should get two lines, each with its own unit price. The reference rules out both an average and a blended rate as substitutes for those separate lines.